# The message stream in the TypeScript Agent SDK

A query in the TypeScript Agent SDK (`@anthropic-ai/claude-agent-sdk`) yields messages, and the type that covers every one of them is the union `SDKMessage`. Conversation members include `SDKAssistantMessage`, `SDKUserMessage`, `SDKPartialAssistantMessage`, `SDKResultMessage`, `SDKSystemMessage` and `SDKCompactBoundaryMessage`. Hooks contribute `SDKHookStartedMessage`, `SDKHookProgressMessage` and `SDKHookResponseMessage`. Tasks contribute `SDKTaskStartedMessage`, `SDKTaskProgressMessage`, `SDKTaskUpdatedMessage` and `SDKTaskNotificationMessage`. The union has many more members, among them `SDKRateLimitEvent`, `SDKAPIRetryMessage` and `SDKPermissionDeniedMessage`.

## The assistant member

`SDKAssistantMessage` is the assistant's response and has `type: "assistant"`. Besides `type`, four fields are always present: `uuid`, `session_id`, `message` and `parent_tool_use_id`, which is `string | null`. The `message` field is a `BetaMessage` from the Anthropic SDK, so `id`, `content`, `model`, `stop_reason` and `usage` sit inside it. The optional fields are `error`, `aborted`, `agent_id`, `timestamp`, `context_usage`, `usage_report`, `user_message_uuid`, `user_message_uuids`, `resume_reason` and `supersedes`.

## Three members that share a type

The `type` field is not always enough to identify a message. These three all have `type: "system"` and differ in `subtype`:

| Message | `subtype` | Agent SDK version |
| :- | :- | :- |
| `SDKControlRequestProgressMessage` | `"control_request_progress"` | v0.3.203 or later |
| `SDKModelRefusalFallbackMessage` | `"model_refusal_fallback"` | v0.3.170 or later |
| `SDKModelRefusalNoFallbackMessage` | `"model_refusal_no_fallback"` | v0.3.193 or later |

The first reports progress on a long-running control request that your client sent. Its `request_id` ties it to that request, and its `status` is either `"started"` or `"api_retry"`.

The other two are emitted when the model ends the stream with a refusal. If the turn is retried on a fallback model, the fallback message arrives with `original_model` and `fallback_model`. If no retry runs, for example because no fallback model is configured, the no-fallback message arrives with `original_model`.